**Q: Before our Claude for Government connector works in Claude Desktop, do I have to ask Anthropic to allowlist our MCP server's address?**

No request to Anthropic is needed, either for the Model Context Protocol (MCP) server's address or for its sign-in provider's. Claude Desktop connects to the server directly from each member's device. What matters is therefore reachability from those devices: every member's machine must be able to reach the server. If the server uses OAuth, the machine must be able to reach the sign-in provider too. When you plan the rollout, check network access from the devices that members run Claude Desktop on.